Every ten minutes, a cron job at a regional seed bank starts a process that checks whether the cataloging agent has anything to do, and it usually finds nothing. The developer would prefer the machine to be told when a job begins.

Claude Managed Agents (beta, header `managed-agents-2026-04-01`) supports this with a webhook-triggered worker. A self-hosted sandbox worker is the process on your own host that claims queued work and runs the agent's tool calls. Define a webhook endpoint in the Claude Console that listens for `session.status_run_started` events, then start the worker when that event fires. No idle poller is needed, but Anthropic must be able to reach the endpoint.

The pattern is available in the Python, TypeScript and Go SDK workers and is not supported by the `ant` CLI. Prebuilt workers are in beta on every model, on the Claude API and Claude Platform on AWS.